**Using the Admins page during first-time setup of Claude for Government**

The Admins page in the Claude for Government tenant admin portal holds the list of tenant administrators, and it has a job to do during first-time setup. The person setting up the tenant should add at least one more tenant administrator there. Doing so means tenant-level access does not rest with a single person.